Dana is a product manager who has to draw a diagram of her team's tutoring app for a planning meeting. A student types a question and Claude's answer appears, but she isn't sure which boxes and arrows belong in between.

For an application built on the Anthropic API, every interaction with Claude follows the same five phases:

1. **Request to server:** the web or mobile app (the client) sends the student's question to the team's own server.
2. **Request to the Anthropic API:** the server passes the question on to Anthropic.
3. **Model processing:** Claude works through the input and generates text.
4. **Response to server:** the API sends the result back.
5. **Response to client:** the server forwards the text to the app, where the student reads it.

Dana's diagram therefore needs three boxes (app, server, Anthropic API), two arrows going out and two coming back.